Four Mythos IDs and three Fable IDs can be chosen as the model behind an autonomous agent. For Mythos, they are `claude-mythos-preview`, `claude-mythos-5`, `claude-mythos-5-1` and `claude-mythos-5-2`. For Fable, they are `claude-fable-5`, `claude-fable-5-1` and `claude-fable-5-2`. The preview model accounts for the difference between the two counts. The feature supporting all of them is Claude Managed Agents, which has beta status.